An owner who deletes "just following up" from one draft should not find the phrase in a later draft written by a different skill. Anthropic's Small Business plugin aims for that result by keeping the owner's writing voice in one place that its writing skills all read, so a single recorded correction reaches every one of them. The common file that carries those corrections is `voice-profile.md`.